Ten minutes before her team's morning check-in, a backend engineer named Dalia can't remember what she finished yesterday on two different services or what she left half done.

The Cognee Memory plugin for Claude Code includes `cognee-standup` for this. It builds a standup or status update from the coding-agent sessions that Cognee recorded. The update covers prompts, tool calls, edited files and what was left open, and it is organized per project, which suits Dalia's two services.

One condition applies. The component's description says to use it only when the user explicitly asks for a standup, so Dalia has to request one directly. The update draws on the sessions Cognee recorded, so she would add anything she did outside those sessions herself.